**Q: I'm an associate at a plaintiffs' firm. What does choosing "plaintiff" in the litigation-legal cold-start interview actually change for me?**

It sets the framing for the calibration questions that follow. In the `/cold-start-interview` skill from anthropics/claude-for-legal, plaintiff-side risk calibration is about case value, contingency economics, client expectations and statute-of-limitations exposure, with the limitations period treated as a cliff you work against.

Demand letters are assertions that you draft and send, and discovery is offensive. Conversations about settlement authority are with the client rather than a GC (general counsel) or board. Because you are a firm associate on the plaintiff side, one more adjustment applies: partner review replaces GC escalation.